**I'm writing a parser for Claude Tag Bundle repository responses. Is each repo an object with a permission field, and does an update return something different from a read?**

Neither. Entries are plain strings, and the list an entry sits in tells you the access level. In the Claude Tag API (beta, Claude Enterprise organizations only), retrieving and updating a Bundle's repositories return the same shape:

```json
{
  "type": "bundle_repositories",
  "bundle_id": "capp_011CZkZjLP1cWxj5EtMmdgbq",
  "repositories": ["acme-labs/*", "acme/api"],
  "read_only_repositories": ["acme/docs"]
}
```

`repositories` is the write access list, `read_only_repositories` is the read-only list, and `bundle_id` identifies the Bundle. Your parser should also handle `owner/*` entries such as `acme-labs/*`, which cover every repository that Claude's GitHub App reaches in that GitHub organization, including ones it reaches later.